# Questions and answers: inputs and outputs of Set RBAC Group Claude Code Managed Settings

This method of the Claude Code Managed Settings API, in beta for Claude Enterprise organizations only, stores Claude Code managed settings for an RBAC Group.

**Where does the `rbac_group_id` path parameter come from?**
The RBAC Groups API supplies it. Group IDs carry the prefix `rbac_group_`, as in `rbac_group_012rppKaSVsmTo6NqRDXQXNF`.

**Does looking up the ID take a separate key?**
No. The scopes `read:rbac_groups` and `write:claude_code_managed_settings` can sit on the same key, so one key can find the group and then write its settings.

**What does a successful call return?**
It returns a `BetaClaudeCodeRBACGroupManagedSettings` object, for example:

```json
{
  "created_at": "2019-12-27T18:11:19.117Z",
  "rbac_group_id": "rbac_group_012rppKaSVsmTo6NqRDXQXNF",
  "rbac_group_status": {
    "type": "active"
  },
  "settings": {
    "foo": "bar"
  },
  "type": "claude_code_rbac_group_managed_settings",
  "updated_at": "2019-12-27T18:11:19.117Z"
}
```

The object names the group, reports its status, includes the settings and gives creation and update timestamps.

**Where does a client find the reason for a failure?**
The response body holds it in `error.details.error_code`. The method can also return the Claude API's general HTTP errors.

**Which codes concern limits on settings?**
Both `settings_document_limit_exceeded` and `settings_history_limit_exceeded` arrive with HTTP status 400.

**What other codes should a client recognize?**
Status 400 also covers `request_body_timeout`, `cmek_key_disabled` and `cmek_feature_unsupported`, while `sandbox_egress_restricted` comes with status 403. Two further codes relate to groups: `rbac_group_order_limit_exceeded` (400) and `rbac_group_not_found` (404).